A video production studio pays most of its editors and camera operators as freelancers through Gusto. Its bookkeeper wants to know whether connecting Claude would cover these people and their payments, or only regular staff.

Freelancers are covered under the term contractor. The Gusto plugin for Claude, listed in the Claude marketplace, connects Claude to a Gusto account and includes six contractor tools in three pairs:

- Contractors: `list_contractors` and `get_contractor`
- Contractor payments: `list_contractor_payments` and `get_contractor_payment`
- Contractor payment groups: `list_contractor_payment_groups` and `get_contractor_payment_group`

Each pair follows one naming pattern, with a plural `list_` tool and a singular `get_` tool. The bookkeeper can therefore see from the names that contractors, their payments and payment groups each have their own tools, separate from employee tools such as `list_employees`.